`hooks/hooks.json`, the file that holds a Claude Code plugin's hooks, is affected when two enabled plugins have the same name. In that situation only one of the two plugins registers the hooks from its `hooks/hooks.json`, and the other plugin's are left out. Claude Code reports the situation with a note in `/plugin`, so the conflict is visible there.